**Pinned default effort**

Pinning the default effort means sending a Claude model's own default value in `output_config.effort` where the field could have been left out. The Claude API treats the explicit default as equivalent to omission, so a request with it and a request without it do not differ for prompt caching, and the pin costs nothing. The equivalence covers only that model's default. An actual change of effort between requests behaves like a change to thinking parameters and invalidates the messages cache.